**Which exception should I expect when something's wrong with a Skill in my request? Using Python.**

Catch `anthropic.BadRequestError`, then check whether the message mentions a skill. With the Anthropic Python SDK and a custom Agent Skill:

```python
client = anthropic.Anthropic()

try:
    response = client.messages.create(
        model="claude-opus-5-6",
        max_tokens=4096,
        container={
            "skills": [
                {
                    "type": "custom",
                    "skill_id": "skill_01AbCdEfGhIjKlMnOpQrStUv",
                    "version": "latest",
                }
            ]
        },
        messages=[{"role": "user", "content": "Process data"}],
        tools=[{"type": "code_execution_20250825", "name": "code_execution"}],
    )
except anthropic.BadRequestError as e:
    if "skill" in str(e):
        print(f"Skill error: {e}")
    else:
        raise
```

The `if` branch is where Skill-specific handling belongs; here it just prints the error. The `else: raise` lets every other bad request propagate, so unrelated failures aren't treated as Skill problems.